# Worked example: reviewing every rule for one issuer

An administrator wants a table of the workload identity federation rules that reference one federation issuer, showing each rule's target service account and who last updated it. The Claude API's List Federation Rules endpoint (beta organization API) supplies the data.

**Narrow the list.** The optional `issuer_id` query parameter, a string, restricts results to rules that reference that issuer. The administrator stores the issuer's ID in `$ISSUER_ID` and an OAuth access token with the `org:admin` scope in `$ANTHROPIC_API_KEY`, since Admin API keys are not accepted.

```bash
curl -sG https://api.anthropic.com/v1/organizations/federation_rules \
    --data-urlencode "issuer_id=$ISSUER_ID" \
    -H 'anthropic-version: 2026-10-21' \
    -H "Authorization: Bearer $ANTHROPIC_API_KEY" \
  | jq -r '.data[] | [.id, .name, .target.service_account_id,
      .updated_at, .updated_by_actor_id] | @tsv'
```

This prints the first page of unarchived rules only.

**Read the columns.** Following the endpoint's example response, the first column holds a rule ID such as `fdrl_01SDCCSbTxrXDpWc1phhtcfK`, and the second holds a name such as `prod-deploy-pipeline`. The third comes from the `target` object, where `service_account_id` begins with `svac_`. That object also carries `service_account_name` and a `type` of `"service_account"`.

**Add more columns if needed.** Each rule, whose `type` is `"federation_rule"`, also has `description`, `attributes`, `issuer_id`, `issuer_name`, `match`, `oauth_scope` and `token_lifetime_seconds`. For history beyond the last update, the object includes `created_at` and `created_by_actor_id`, as well as `archived_at` and `archived_by_actor_id`.